The default hold notice template in the legal-hold skill of Anthropic's litigation-legal plugin (claude-for-legal repository) names seven places where the duty to preserve applies. A legal hold is an instruction to keep documents and communications potentially relevant to a matter, and the template lists its reach as follows:

```
This preservation obligation applies to:
- Email (including sent, archived, deleted folders)
- Slack/Teams/messaging platforms
- Shared drives and cloud storage
- Personal devices used for company business (BYOD)
- Paper documents
- Voicemails
- Calendar entries and meeting notes
```

Both electronic and physical records appear on the list, and email coverage reaches beyond the inbox.